Marketplaces in managed settings are one of the sources exempt from `allowManagedPermissionRulesOnly` for plugin `allowed-tools` frontmatter, in Claude Code v2.1.284 or later. A marketplace counts when it is declared in `extraKnownMarketplaces`, or when a `strictKnownMarketplaces` entry matches it, provided that entry isn't a `hostPattern` or `pathPattern` entry. Entries that an embedding host supplies as parent settings don't earn the exemption. The `allowed-tools` field is where a plugin's skills and commands pre-approve tools.